Paying for twelve months in advance does not mean that a mid-year seat upgrade costs a full year's price. An organization that upgrades seats partway through is billed only for the days that remain in its subscription year. This is the billing model of the annual Claude Team plan, where the initial charge for the year is collected up front.